**We'd like a dashboard of Inference hooks traffic by product, app and model, plus conversation length. Which fields feed that?**

The prompt frame, which Anthropic posts to a Claude Enterprise organization's AI security server before inference starts, has what you need:

```json
{
  "source": {
    "application": "claude-ai",
    "client": "web"
  },
  "model": "claude-sonnet-4-5"
}
```

In this excerpt, `source.application` names the Claude product and `source.client` names the kind of app. `model` is the public model identifier for the request. It's null when unavailable, so give the dashboard an "unknown" bucket. For length, use `messages`, the array holding the conversation transcript up to the current model call.